**An overnight run in a disposable environment**

Kenji, a research engineer, wants Claude Code to work through a task overnight with no approvals and no list of permitted tools to maintain. He plans to run it on Linux.

The setup for fully unattended work skips permission prompts, with a few exceptions:

```bash
claude -p "<prompt>" --dangerously-skip-permissions
```

Isolation is required here. Kenji must run the command in a container, a VM or the sandbox runtime, because that boundary decides what actions can reach. On Linux and macOS he also has to run it as a non-root user.

A few calls would still prompt even in this mode. In a `-p` run like his, Claude Code denies those calls instead of asking. Cloud sessions ignore this mode when it comes from settings files.